Copying an existing asset in Zoom Contact Center's Asset Library is done with POST `/contact_center/asset_library/assets/{assetId}/duplicate`, which has the operation ID `duplicateAnAsset`. Deleting an asset's items is a separate call from deleting the asset: it uses DELETE `/contact_center/asset_library/assets/{assetId}/items`, and its operation ID is `Deleteassetitems`. The partner-built Zoom plugin for Claude lists both in `contact-center.md`, its inventory of the Zoom Contact Center API.